Two engineers at a pharmacy-software startup disagree about their prescription prototype. One wants the drug written inside each order, and the other wants orders to point at a separate drug record.

Both designs fit the FHIR R4 MedicationRequest resource. The `fhir-developer` skill in Anthropic's experimental Claude for Healthcare plugin says in its resource examples reference that MedicationRequest requires `status`, `intent`, `medication[x]` and `subject`. The `medication[x]` element can take either of two forms. With `medicationCodeableConcept`, the coded drug sits inline:

```json
"medicationCodeableConcept": {
  "coding": [{"system": "http://www.nlm.nih.gov/research/umls/rxnorm", "code": "1049502", "display": "Acetaminophen 325 MG"}]
}
```

With `medicationReference`, the order points to a Medication resource:

```json
{
  "resourceType": "MedicationRequest",
  "status": "active",
  "intent": "order",
  "medicationReference": {"reference": "Medication/123"},
  "subject": {"reference": "Patient/456"}
}
```